A platform engineer has been asked to put her company's Anthropic setup under version control, and she would rather start from something that already works than from an empty file. The Anthropic Terraform provider, which manages an Anthropic organization and Claude Managed Agents resources as code, ships working starting points in the `examples` directory of its GitHub repository, anthropics/terraform-provider-anthropic. Each example is a complete configuration that can be copied and run.

The examples come in two groups. The Organization group, under `examples/organization/`, has `quickstart`, `federated-ci`, `federated-ci-gitlab` and `federated-ci-hcp-terraform`. The Claude Managed Agents group, under `examples/managed-agents/`, has `quickstart`, `scheduled-deployment`, `coding-agent`, `multi-agent-team`, `multiple-identities` and `bedrock`. She picks the one closest to her goal, copies it and runs it. The provider is in public beta, so later breaking changes may require updates to her configuration.